Before handing her flashcard app's repository to an agent, a language teacher turned developer wants to know which interpreter answers when the agent types a bare command. The app has a Python grading script, a JavaScript front end and a small Ruby exporter, and she has been guessing versions in her prompt.

A Claude Managed Agents (beta) cloud sandbox, the Anthropic-managed Linux container where the agent executes code, maps each plain command to a default version:

| Command | Version |
| --- | --- |
| `python3` | Python 3.11 |
| `node` | Node.js 22 |
| `ruby` | Ruby 3.3 |

If those versions suit the code, the agent needs no version instructions. Others are installed alongside them: Python 3.10, 3.12 and 3.13, Node.js 24, and Ruby 3.1 and 3.2. These versions apply to `cloud` environments; a self-hosted sandbox has whatever its worker provides.